The saved prompt of a Claude Code cloud scheduled task (formerly a routine, in research preview) reaches the session as its assignment when a trigger fires. The session carries it out and doesn't treat it as untrusted content that arrived mid-conversation. The trigger attests to one thing only: an authorized session on your account stored the prompt ahead of time. The fired prompt is therefore not live user input and can't act as approval or consent for actions during the run. Content that the session fetches while running keeps its normal handling.